A ski-resort concierge bot lets Claude call a weather function. The function's input is described twice in the Rust project, once as a struct and once as a hand-typed JSON schema string, and a renamed field has already left the two out of step.

With tool use in the Anthropic Rust SDK (beta), the struct is the only definition needed:

```rust
// cargo add anthropic schemars serde --features anthropic/schemars,serde/derive
#[derive(serde::Deserialize, schemars::JsonSchema)]
struct GetWeather {
    /// The city to look up
    city: String,
}
```

The `schemars` crate derives the schema from the type and from its doc comments, so the `///` line above `city` feeds into it. `Tool::for_type::<GetWeather>("get_weather")` builds the tool from that type. When a tool call comes back, `let GetWeather { city } = call.parse_input()?;` delivers its input as the same struct, and the schema string can be deleted.